The 2026 State of AI Agents Report, published on claude.com, offers a rule for choosing where to deploy AI agents. It recommends that organizations prioritize use cases where agents can either amplify expert judgment, as in data analysis, or eliminate low-value work, as in process automation. The report sets these two aims against simply digitizing existing manual processes.